**`metadata={"team": None}` deletes a key**

In a Python update to a Claude Managed Agents (beta) agent, `metadata={"team": None}` removes the `team` key and leaves the other keys in place. Python's `None` is the JSON `null`, and a `null` value is the way to delete a specific key. The explicit value is needed because `metadata` is merged at the key level: keys in the request are added or updated, and keys missing from it are preserved.

```python
client.beta.agents.update(
    agent.id,
    metadata={"team": None},
)
```